`API Error: 401` in Claude Code can come from a storage problem when the Claude Code configuration directory sits on a network filesystem, such as a network home directory. Claude Code saves a new or renewed login to the plaintext `.credentials.json` file, and it can't do that when there is no room left. So if a request fails with this error and your configuration directory is on a network filesystem, check whether that filesystem is full or whether you have used up your quota on it.